**Is there something in the Claude marketplace for planning email marketing, and who makes it?**

Yes. Email Marketing Skills - Automations.app is a plugin listed in the Claude marketplace, and its publisher is Poptin. The plugin contains 21 skills that cover the planning side of email marketing in four areas: campaigns, email automations, segments and signup flows. Someone looking to plan a campaign, lay out an automated sequence of emails, divide a subscriber list into segments, or work out how new subscribers sign up will find that work among the 21 skills that Poptin bundles in the plugin.